Omar, treasurer at an engineering consultancy, chose to pay for Claude from the company's bank account. He has been checking the statement each morning, waiting for Anthropic to withdraw the money, and nothing has moved.

Nothing will move until he sends it. On a self-serve Claude Enterprise plan, ACH bank transfer is a push-based payment method, meaning that the paying organization starts the transfer. Omar needs to go into his bank's interface and initiate an ACH transfer to Anthropic's virtual bank account number, known as a VBAN. The step matters for timing as well: when an organization chooses ACH, its plan isn't activated until Anthropic receives the payment, and that can take up to five business days.